A marketing coordinator asks Claude about a budget table in Databricks and gets no figures, although a colleague in finance got figures from the same question. A likely explanation is that the two accounts hold different permissions. When a user signs in to Claude's Databricks connector with their own Databricks account, Claude can only access the data that this user can access.

The limits come from Unity Catalog, through which Claude reaches the organization's Databricks data. They cover functions too: Claude can execute only the ones that the account has permission to use. Rewording the prompt will not open a table that the coordinator's account cannot read, because Claude's reach under this sign-in method matches the account's own.